# What each side controls in MCP's `subscriptions/listen`

The `subscriptions/listen` method of the Model Context Protocol (MCP), specification version 2026-07-28, gives a client a long-lived channel for notifications. Its types divide control between the two parties.

The client decides what flows over the channel. It does so with a `SubscriptionFilter`, passed as `notifications` in the request:

```ts
interface SubscriptionFilter {
  toolsListChanged?: boolean;
  promptsListChanged?: boolean;
  resourcesListChanged?: boolean;
  resourceSubscriptions?: string[];
}
```

All four fields are optional: three are booleans, and `resourceSubscriptions` is an array of strings. The filter binds the server, since a notification type that the client has not explicitly requested MUST NOT be sent on the stream.

The server, in turn, signals a graceful end by sending a result:

```ts
interface SubscriptionsListenResult {
  resultType: string;
  _meta: SubscriptionsListenResultMetaObject;
  [key: string]: unknown;
}
```

Here both named fields are required. Beyond the `resultType` string and the `_meta` object, the body of the result is empty.

Inside that `_meta`, a server may describe its own software under the key `io.modelcontextprotocol/serverInfo`. This description is a claim that the server makes about itself, and the protocol performs no verification of it. It is meant to be shown to users, written to logs and consulted while debugging. A client SHOULD NOT alter its behavior according to the value, and it SHOULD NOT rely on the value when making security decisions.